**Q: I used my message thread seconds ago, so it can't have expired. Can I skip the 404 handling when I send an async tool's result right after?**

Keep the handling. On a Messages API message thread (beta `message-threads-2026-08-12`), a continue request that delivers a result can fail with a 404 whose `error.details.error_code` is `thread_not_found`, and recent use doesn't rule it out. Check for it every time you send a late result, the output of an async call delivered on a later request, and replay the conversation in a new create request when it appears. This Python SDK helper reads the code:

```python
import anthropic

def error_code(e: anthropic.APIStatusError) -> object:
    body = e.body if isinstance(e.body, dict) else {}
    return ((body.get("error") or {}).get("details") or {}).get("error_code")
```